# How to list a memory store's version history on the Claude API

The beta memory stores endpoints of the Claude API record each change to a memory as a `memory_version` object. The List Memory Versions endpoint returns those records for one store.

**1. Find the store ID.** The endpoint is a GET request to `https://api.anthropic.com/v1/memory_stores/{memory_store_id}/memory_versions`. The `memory_store_id` in the path is the `memstore_...` ID of the store whose history you want.

**2. Send the request.** Pass your API key as a bearer token, along with the version header and the beta header:

```bash
curl https://api.anthropic.com/v1/memory_stores/$MEMORY_STORE_ID/memory_versions \
    -H 'anthropic-version: 2026-10-21' \
    -H 'anthropic-beta: agent-memory-2026-07-22' \
    -H "Authorization: Bearer $ANTHROPIC_API_KEY"
```

The pair `anthropic-version: 2026-10-21` and `anthropic-beta: agent-memory-2026-07-22` is also what the documented requests send on Claude Platform on AWS and on Google Cloud (Anthropic managed), so these two lines carry over if the script moves to either platform.

**3. Read the result.** A 200 response is a JSON object with two top-level fields. The `data` array holds one page of `memory_version` objects, newest first. The `next_page` field holds a cursor, an opaque-looking string such as `"page_MjAyNS0wNS0xNFQwMDowMDowMFo="`.

**4. Fetch the remaining pages.** Repeat the request with the cursor as the `page` query parameter, and leave `page` out only for the first page:

```bash
curl -G https://api.anthropic.com/v1/memory_stores/$MEMORY_STORE_ID/memory_versions \
    --data-urlencode "page=page_MjAyNS0wNS0xNFQwMDowMDowMFo=" \
    -H 'anthropic-version: 2026-10-21' \
    -H 'anthropic-beta: agent-memory-2026-07-22' \
    -H "Authorization: Bearer $ANTHROPIC_API_KEY"
```

Stop when `next_page` is `null`, which means there are no more results. A page holds 20 versions by default, and the `limit` parameter accepts values from 1 to 100.